**400 versus 429 for Claude API spending caps**

Statuses 400 and 429 both report spending caps on the Claude API, and they point to different caps:

| Cap reached | Status |
| --- | --- |
| Organization or workspace spend limit that you set | 400 |
| Monthly spend cap of your usage tier | 429 `rate_limit_error` |
| Spend limit on the Claude Code workspace | can be 429 instead of 400 |

The Claude Code workspace is the exception among the limits you set yourself.